A team that wants to keep a Claude skill in Terraform code can declare it with the Anthropic Terraform provider (GitHub repository anthropics/terraform-provider-anthropic). A skill here is a directory of files, and the file at the root of that directory is `SKILL.md`. The provider has a resource called `anthropic_skill`, and the beta version of that resource is named `anthropic_beta_skill`.

```terraform
resource "anthropic_beta_skill" "from_directory" {
  dynamic "file" {
    for_each = fileset(path.module, "runbooks/**")
    content {
      path   = file.value
      source = "${path.module}/${file.value}"
    }
  }
}
```